A command-line assistant for game developers prints whatever the first Claude reply contains. Sometimes that reply is a paused turn, and the user sees unfinished work.

The main agent loop in the Claude API orchestration-mode example (Python SDK, `claude-opus-5-6`) decides by checking `stop_reason`, the response field saying why generation ended. After each call inside its loop, it runs:

```python
self.messages.append({"role": "assistant", "content": response.content})

if response.stop_reason == "pause_turn":
    continue
calls = any(block.type == "tool_use" for block in response.content)
if response.stop_reason not in ("tool_use", "max_tokens") or not calls:
    text = "".join(
        block.text for block in response.content if block.type == "text"
    )
    return text
```

The full `response.content` is always stored as an assistant message. On `pause_turn`, the loop calls the API again without adding a user message. It returns the joined text when there are no `tool_use` blocks (tool call requests), or when `stop_reason` is neither `tool_use` nor `max_tokens`.